**Can I look up any company or place at all by name with the Carbon Arc MCP Server?**

Not necessarily. Searching by name is one of the core functions of the Carbon Arc MCP Server, and it covers three kinds of things: companies, locations and metrics. Carbon Arc's listing in the Claude marketplace attaches a condition, though, since the search is "based on available data." A name search therefore works within the data that is available through the server, and the listing does not promise that every company, location or metric will turn up.